**Setting up an agent in the Claude Console UI, no SDK. I need a site blocklist, a limit on fetched page size and localized search. Is that all on one screen?**

It takes two places. For a Claude Managed Agents agent, allowed or blocked domains are set on the agent form: find the **Built-in tools** card and use its `web_search` and `web_fetch` rows. Each tool keeps its own list, so set the blocklist on every row where you want it.

The other two settings go in the **Raw** view of the agent's configuration. Add `max_content_tokens` there to cap the content that `web_fetch` brings in, and add `user_location` to localize `web_search` results.